An operations manager at a payer sits beside a reviewer during a trial run and asks whether the provider check, the diagnosis check and the policy search wait on one another, and how the reviewer can tell what is happening.

Step 2 of the Intake & Assessment subskill, in the prior-auth skill of Anthropic's anthropics/healthcare repository, is titled "Parallel MCP Validation". It tells Claude to run three connector calls in parallel for efficiency: the NPI lookup of the provider, the ICD-10 validation of diagnosis codes, and the CMS coverage policy search.

Claude is also told to display a status message before and after each call. For diagnosis codes, the first reads "Validating diagnosis codes via ICD-10 MCP Connector..." and the message after success reads "ICD-10 MCP Connector completed successfully - [N] codes validated".